**Picking between two Cookbook recipes**

Two colleagues at a logistics firm both see long Claude sessions outgrow their context. Hye-jin runs a chat interface where dispatchers talk with Claude, and she wants to decide herself how and when history gets condensed. Omar runs an agentic workflow and would rather have the SDK handle condensing for him.

They need different Claude Cookbook recipes. "Session memory compaction" (January 2026) focuses on manual control patterns for conversational applications, so it suits Hye-jin: she writes the session memory prompt and builds the summary in the background with Python threading. Compaction here means compressing the conversation into a summary so work can continue within the context limit.

Omar should turn to the separate recipe "Automatic Context Compaction", which covers automatic SDK-based compaction in agentic workflows. The deciding questions are manual versus automatic, and conversational app versus agentic workflow.